# Questions and answers: keys and auto-follow in Claude Code fullscreen rendering

*These answers cover fullscreen rendering, a research preview in the Claude Code CLI that you turn on with `/tui fullscreen`.*

**What scrolls the conversation, the terminal or Claude Code?**
Claude Code does. `PgUp` moves up by half a screen and `PgDn` moves down by the same amount, while the mouse wheel covers a few lines at a time.

**How do I reach either end quickly?**
Press `Ctrl+Home` for the start of the conversation. `Ctrl+End` goes to the latest message and also re-enables auto-follow, which keeps the view on new output as it arrives.

**My laptop has no `PgUp`, `PgDn`, `Home`, or `End`. What do I press?**
On such keyboards, MacBooks included, hold `Fn` and use the arrows. `PgUp` is `Fn+↑`, `PgDn` is `Fn+↓`, `Home` is `Fn+←`, and `End` is `Fn+→`.

**Then is `Ctrl+Fn+→` the jump to the bottom on a MacBook?**
No. That combination doesn't reach Claude Code on macOS, which leaves a MacBook without a working default chord for the jump. Three alternatives exist: click the `Jump to bottom` button shown while you are scrolled up, scroll down to the end with the mouse wheel so that following resumes, or rebind the `scroll:bottom` action to a chord your keyboard can send.

**Can I stop following from switching back on?**
Yes. Open `/config` and set Auto-scroll to off. Auto-follow then stays paused after you send a message or scroll to the bottom.